Which parts of each reply can a smart-home voice hub still read once its OpenAI Python SDK code talks to `claude-opus-5-6`? The hub's handler looks at seven values: why generation stopped, the choice's position, the speaker role, the text, any requested device actions, a refusal note and an audio clip.

Through Anthropic's OpenAI SDK compatibility layer, which serves OpenAI-style requests at `https://api.anthropic.com/v1/`, five of the seven arrive as expected. Inside `choices[]`, the fields `finish_reason`, `index`, `message.role`, `message.content` and `message.tool_calls` are fully supported, so the code that reads text and dispatches light or thermostat actions can stay.

The remaining two never carry data. `choices[].message.refusal` and `choices[].message.audio` are always empty. A branch waiting for a value in `refusal` will not run, and the hub cannot play speech from `audio`; it has to hand `message.content` to its own speech step.